**A 404 for a Plugin that clearly exists**

Mei runs a nightly job at a publishing house that checks who has been given each Plugin. It works for the Plugins that editors own, but it returns 404 for the house style Plugin, which belongs to the organization itself. She has confirmed the ID twice.

The response is expected. In the Claude Plugins API, `GET /v1/organizations/plugins/{plugin_id}/shares` (List Plugin Shares) applies to member-owned Plugins, whose owners share them with the organization, an RBAC Group or one member. An organization-owned Plugin has installation settings instead of shares, so this path returns 404 for one.

Mei changes the job to call the shares endpoint only for member-owned Plugins and leaves the organization-owned ones out of that loop. Her company is a Claude Enterprise organization, the only kind that has the Plugins API.